**One call at a time per toolset**

A browser toolset or computer toolset in the Claude Python and TypeScript SDKs executes its calls one at a time. The behavior is fixed, and no setting turns it off. If a turn contains several calls for the same toolset, such as a `left_click` followed by a `type` on the computer toolset, they don't overlap. Both toolset classes are in beta.